**Q: Someone on my team mentioned EasyPost in Claude. What is that, exactly?**

EasyPost is a plugin listed in the Claude marketplace. Adding it to Claude lets you connect your EasyPost account and then manage your shipping from inside a Claude conversation. The listing carries the tagline "Make smarter shipping decisions, instantly." The plugin works against the EasyPost account that you connect, so requests such as getting rates, buying a label or checking where a package is are made by asking Claude. The marketplace page has an "Add to Claude" link for installing it.